An IT administrator gets a ticket from a developer on Windows. Links in the monitoring dashboard open Claude Code in a plain PowerShell window, and the developer asks which setting moves them to Windows Terminal, which isn't on the machine yet.

The dashboard links are Claude Code deep links, `claude-cli://` URLs that start Claude Code in a new terminal window. On Windows the order of terminals is fixed: the handler prefers Windows Terminal, then PowerShell, then `cmd.exe`.

The administrator should therefore install Windows Terminal. Since it is first in the order, deep links will open there and not in a PowerShell or `cmd.exe` window. A test from PowerShell looks like this:

```powershell
Start-Process "claude-cli://open?repo=acme/payments&q=review%20open%20PRs"
```

On success, a new terminal window opens with Claude Code running and the prompt pre-filled.